**My agent loop appends each tool result as soon as it finishes. Could that be hurting parallel calls?**

*We're on the Claude API. Each result becomes its own user message, and Claude now calls tools one at a time even when the lookups are unrelated.*

Yes, that is the likely cause. When Claude calls tools sequentially although parallel calls would be better, suspect the formatting of the message history. Collect the results and send all the `tool_result` blocks in ONE user message, not one per turn:

```text
assistant: tool_use (A), tool_use (B)
user:      tool_result (A), tool_result (B)
```

In your loop, that means waiting until every tool from the assistant response has finished, then building a single user message that holds all of their results.